**Q: I'm new to selling on Shopify and have a product launch coming up. Could Claude help me write the promo email with that Automations.app plugin?**

Yes. The Shopify Sales & CRO Skills - Automations.app plugin includes a skill called `shopify-email-campaigns`, and launches are one of its listed uses. It drafts promotional or repeat-purchase email campaigns that are permission-based, meaning they are written for people who have agreed to receive them. Each draft is tailored to a specific Shopify product, collection or storefront URL, so for your launch you could point it at the product you are introducing. Beyond launches, the skill is meant for things like seasonal offers, customer segments, offers in general, and campaign copy.